`content_block_stop`, the event that ends a content block in a Claude Messages API stream, can carry `incomplete: true` when the request enables Resumable Messages. That feature is in beta. A block closed with this flag isn't part of the final `content`. Client code should skip parsing the block's tool input, and it should not wait for the block's thinking signature.